# Troubleshooting: misreadings of "Hosted on Azure" with Claude Desktop on 3P

These entries concern Claude Desktop in third-party (3P) mode with Microsoft Foundry as the inference provider and a model deployment set to Hosted on Azure, one of Foundry's two hosting options for Claude models.

**"I can't find the inference service in our Azure tenant."**
It isn't there. Hosted on Azure means that an Anthropic-operated service runs inference on Azure infrastructure, outside your tenant.

**"Our architecture notes say Microsoft operates the model."**
Correct the notes. Anthropic operates the Claude models in Foundry and handles conversation data as an independent processor for Microsoft. This holds for Hosted on Azure and equally for the other option, Hosted on Anthropic. Use of Claude through Microsoft Foundry is subject to Anthropic's data use terms.

**"We assumed conversation content exists only on the device."**
The app does store conversation content on the local device, and it sends that content only to your configured inference endpoint. At the endpoint, Anthropic processes prompts and completions on Azure infrastructure and stores retained content on Azure as well. Content that Anthropic's safety systems flag for Anthropic's review is part of that retained content.

**"We wrote that all data stays on Azure."**
That statement is too broad. Operational data, which contains no prompts or completions, is kept on Anthropic's systems outside Azure. It includes items such as usage and billing data, identifiers, and safety classifier scores.

**"Where are Anthropic's certifications?"**
The Anthropic Trust Center at trust.anthropic.com is the place for Anthropic's certifications and compliance reports.